**Decision guide: base64 or the Files API for a PDF sent to Claude**

The Claude Messages API takes a PDF in a `document` content block, and two of its source kinds start from a file you hold yourself.

*Choose base64 when the PDF is local or has no URL.* The encoded file rides in the request body: `{"type": "document", "source": {"type": "base64", "media_type": "application/pdf", "data": pdf_data}}`, with the question in a `text` block afterward. On Amazon Bedrock and on Claude Models on Google Cloud (Google managed), base64 is the only source kind available.

*Choose the Files API when the PDF will be used repeatedly, or when you want to skip the encoding overhead.* The Files API stores an upload and returns an ID that messages can cite. It also keeps request payloads small for large PDFs. On Microsoft Foundry, `file_id` sources need a Hosted on Anthropic deployment. In the Python SDK:

```python
import anthropic

client = anthropic.Anthropic()

with open("/path/to/document.pdf", "rb") as f:
    file_upload = client.files.upload(file=("document.pdf", f, "application/pdf"))

message = client.messages.create(
    model="claude-opus-5-6",
    max_tokens=1024,
    messages=[
        {
            "role": "user",
            "content": [
                {
                    "type": "document",
                    "source": {"type": "file", "file_id": file_upload.id},
                },
                {"type": "text", "text": "What are the key findings in this document?"},
            ],
        }
    ],
)
```

*Then match the workload to a companion feature.* If you analyze the same document many times, prompt caching improves performance. If you have a high volume of documents, batch processing with the Message Batches API handles them. If an application needs particular values from a document passed into a function, tool use lets Claude extract that information as tool inputs.